**Team convention: two `ant` profiles, one gateway**

Our shells export `ANTHROPIC_BASE_URL` so that Claude API traffic passes through a gateway. This note records how we use the `ant` CLI's profiles (stored logins) in that setup.

**Each administrator keeps `default` and `admin`.** The OAuth scopes chosen at `ant auth login` remain on the profile and appear on every token it issues. A profile holding `org:admin`, the scope for organization-administration endpoints, therefore always yields privileged tokens. Inference runs on `default`, administration runs on `admin`, and `--profile` or `ANTHROPIC_PROFILE` selects between them.

**The admin token bypasses the gateway.** Three measures work together:

```sh
# ant 1.39.0 or later
ant auth login --profile admin --admin --base-url https://api.anthropic.com
ant profile set base_url https://api.anthropic.com --profile admin
env -u ANTHROPIC_BASE_URL ant --profile admin models list
```

The flag on the first line keeps the login itself off the gateway. The second line is needed because an existing profile holds on to the base URL from its first login. The `env -u` prefix on the third line starts every command we run on `admin`. Since the login also activates `admin`, we follow it with `ant profile activate default`.

**Scripts receive the unprivileged token.** With `default` active again:

```sh
unset ANTHROPIC_API_KEY
set -a; eval "$(ant auth print-credentials --env)"; set +a
```

The `unset` comes first because an API key wins over `ANTHROPIC_AUTH_TOKEN`. An exported token has a short life and no automatic refresh, so long jobs repeat the second line before the token expires.